Priya maintains a research agent for her company's analysts. It is built with the Claude Agent SDK in Python and deployed from the Claude Cookbook's "Hosting your agent" example. She wants to see each turn and tool call, and she has started adding print statements around the request handler.

That work is unnecessary, because the Claude Agent SDK emits OpenTelemetry spans (trace records of individual operations) for every turn and every tool call. Priya only has to tell the container where her collector is, using two environment variables:

```
OTEL_EXPORTER_OTLP_ENDPOINT=http://your-collector:4317
OTEL_SERVICE_NAME=research-agent
```

She sets them wherever her host is configured: `docker-compose.yml` for Docker, `modal_app.py` for Modal, or the Deployment for Kubernetes. The example's HTTP server, `server.py`, needs no code changes.